A procurement officer at a payments company dislikes paying for software regardless of whether it solves anything. She would prefer a supplier that earns more only when it delivers more.

Gradient Labs, which builds AI customer support for financial institutions on Claude, uses an outcome-based pricing model, in which charges are tied to results. The model includes tiered pricing for more complex resolutions, where a resolution is a query handled end to end without human intervention. According to Anthropic's case study, this arrangement aligns Gradient Labs' incentives with its customers' goal of achieving higher automation rates. The case study also described the pricing as profitable and as enabling teams to automate complex resolutions.